The supplier-caused flag produced by the `root-cause-capa` skill in Anthropic's Claude for Manufacturing plugin carries its own `approval_state`. The determination behind it needs a human owner, because it is a commercially significant claim: it says a vendor caused a defect, and it starts a search for an alternate source. Downstream, the plugin's `supplier-quote-request` skill blocks on any flag whose state is anything other than approved.